Building a skill and distributing it are controlled separately in Claude Enterprise custom roles, and distribution is split by audience. Sending skills and plugins to particular colleagues falls under Share skills and plugins with org members, while reaching a group falls under Share skills and plugins with groups. Giving a skill to everyone at once depends on Share skills with the full organization. Making or uploading a custom skill in the first place depends on Create skills.